Each festival that an events agency takes on gets its own crew, and a coordinator sets up those crews by hand in the agency's Claude Enterprise organization. A developer wants the booking system to do it, but the only credential she has was made for inviting people.

She needs an Enterprise Admin API key with the `write:rbac_groups` scope. With it, the Admin API can create, rename, and delete groups and add or remove their members. The `write:members` scope covers member and invite writes, not groups. Group `GET` endpoints need `read:rbac_groups`.

Two things stay out of the booking system's reach. Groups provisioned by the identity provider (`source_type: "scim"`) have their name and membership owned there. Custom roles are managed in claude.ai organization settings, and the API only reads them, for example with `GET /v1/organizations/rbac_roles`.